To let a translation agent reuse a board-game publisher's glossary, a developer planned a small service that would fetch entries on request, plus a prompt paragraph explaining how to call it.

Claude Managed Agents makes the service unnecessary. A memory store (public beta) holds small text documents that persist across sessions, and a session receives one through its `resources[]` array at creation time, shown here in Python:

```python
session = client.beta.sessions.create(
    agent=agent.id,
    environment_id=environment.id,
    resources=[
        {
            "type": "memory_store",
            "memory_store_id": store.id,
            "access": "read_write",
        }
    ],
)
```

The store is then mounted into the session's container as a filesystem directory. The agent opens glossary files and saves new terms with the ordinary file tools it already uses. It also learns about the directory without help, because a note in the system prompt tells it that the mount is there.